**What the five-year credential is in a Claude Enterprise MCP tunnel**

*A colleague said our tunnel certificates are good for five years, but I also see 90 days mentioned. Which is it?*

Both numbers are right, for two different credentials. The five years belong to the certificate authority (CA), which signs the server certificate. The server certificate, which identifies your proxy to Anthropic, lasts 90 days. These lifetimes hold when the tunnel stack's setup component creates the certificates. The CA needs attention eventually, because requests fail when it expires. You replace it, and the replacement requires a new setup token, which an Owner creates in claude.ai. Plan on asking for a fresh one at that point, since setup tokens last only 1 or 7 days.